# Troubleshooting: the MCP App server runs but no UI appears

**Symptom.** The Model Context Protocol server for your MCP App is listening at `http://localhost:3001/mcp`, yet the interface is nowhere to be seen.

**Check 1: Is there a host?** A server supplies the UI but does not draw it. Rendering takes an MCP host that supports MCP Apps: Claude (web), Claude Desktop, or basic-host, the test host in the `ext-apps` repository. If none is connected, nothing is wrong with the server yet.

**Check 2: With basic-host, was it told which server to use?** Connecting it to a specific server takes the `SERVERS` environment variable, written as a JSON array of URLs. Run the command from `ext-apps/examples/basic-host/`. For macOS and Linux:

```bash
SERVERS='["http://localhost:3001/mcp"]' npm start
```

For Windows PowerShell:

```powershell
$env:SERVERS='["http://localhost:3001/mcp"]'; npm start
```

**Check 3: With Claude, is the local server reachable from the internet?** Start a tunnel in its own terminal:

```bash
npx cloudflared tunnel --url http://localhost:3001
```

**Check 4: Does the public URL end in `/mcp`?** The tunnel command targets `http://localhost:3001` with no path, and you append `/mcp` to the generated address yourself, giving something like `https://random-name.trycloudflare.com/mcp`.

**Check 5: Was the URL added to Claude?** The public address has to be registered as a custom connector. The path through the interface starts at your profile and continues to **Settings**, **Connectors**, and **Add custom connector**.